**Why an Admin API key will not add a service account to a workspace**

An Admin API key is the wrong credential for putting a service account into a workspace through `POST /v1/organizations/service_accounts/{service_account_id}/workspaces`. What works is an OAuth access token scoped to `org:admin`, issued either by running `ant auth login --scope org:admin` or through a workload identity federation rule. This requirement belongs to the Claude API's beta organization method Add Workspace To Service Account, which refuses Admin API keys as a form of authentication.